**Q: What will I be asked about data when I submit a plugin to Anthropic's directory? I'd like to have answers ready.**

The **Data handling** step of the submission in the developer portal at claude.ai/directory/manage has four questions, and you answer each of them:

- whether the plugin reads or stores personal data
- whether it sends data to services other than its declared connectors
- how long it keeps data
- whether it's intended for people under 18

This step comes after **Listing details** and before **Compliance** in a **Plugin bundle** submission.